**When I return tool output to Claude Opus 5.6, I like to tack on a short text note such as "keep going." Any risk?**

Yes, it can cause a 400 error. When a response calls server tools and client tools together, your reply to it must contain only `tool_result` blocks, the blocks that carry tool output back to the model. Adding a text block breaks that rule, and the Messages API request fails. Claude Opus 5.6 makes these combined server and client tool calls more often than Claude Opus 5.5 does, so a tool loop that seldom met the case on Claude Opus 5.5 can meet it more after the move. Check the loop and send nothing but `tool_result` blocks in those replies.